**My Claude Agent SDK agent's replies show up in a web chat window, not a terminal. Does that affect which system prompt I should use?**

It does. A chat UI is what's called a different surface from Claude Code, meaning the output isn't read in a terminal by the person who triggered it. Structured-output consumers and non-coding automation fall in the same group. Each of these needs a custom prompt that matches how its output is rendered and reviewed, rather than the `claude_code` preset (the Claude Code CLI's system prompt).

One exception applies: unattended coding automation, like a CI job that reviews diffs, still fits the preset. With a custom string, the SDK sends only your text, so include the tool guidance and safety instructions your chat agent needs.